# How to check and stop work in a self-hosted Managed Agents environment

A self-hosted environment in Claude Managed Agents has a work queue on Anthropic's side, which your workers long-poll. Two control-plane calls let an operator inspect that queue and stop an item in it.

**1. Use the right credential.** Workers authenticate with the environment key (`ANTHROPIC_ENVIRONMENT_KEY`). The `stats` and `stop` calls do not: they take `x-api-key`, together with the beta header value `managed-agents-2026-04-01`.

**2. Run the calls away from the worker.** Putting `ANTHROPIC_API_KEY` on the worker host exposes an organization-scoped credential to the agent's tool calls, so use a separate machine.

**3. Read the queue.** With the Python SDK:

```python
import anthropic

client = anthropic.Anthropic()
stats = client.beta.environments.work.stats(environment_id)
```

The REST form is `GET /v1/environments/{id}/work/stats`, and the CLI form is `ant beta:environments:work stats`. The result has this shape:

```
{type:"work_queue_stats", depth, pending, oldest_queued_at, workers_polling}
```

**4. Stop an item.** Pass the work item's ID first and the environment ID as a keyword argument:

```python
client.beta.environments.work.stop(work_id, environment_id=environment_id)
```

Over REST, send `POST /v1/environments/{id}/work/{work_id}/stop`. From a terminal, run `ant beta:environments:work stop`. The call returns `work.state`.

The methods differ in scope, and their arguments reflect it: `stats` describes a whole environment's queue and needs only the environment ID, while `stop` acts on one work item and needs both identifiers.